Generating testing workpapers, choosing audit samples, classifying control deficiencies and getting ready for an internal or external audit are the four situations that Anthropic's finance plugin covers with one skill. That skill supplies a control testing methodology, approaches to sample selection and documentation standards for SOX 404 compliance. It is called `audit-support`, it lives at `finance/skills/audit-support/SKILL.md` in the `anthropics/knowledge-work-plugins` repository on GitHub, and its frontmatter carries this setting:

```yaml
user-invocable: false
```